Stripe maintains 5.5 nines of reliability, and developer infrastructure lead Scott MacVicar sees AI agents as the path to even higher standards. "If we rely on a human doing something, those are measured in minutes. If we have an agent doing it, we can measure that in seconds," he said in Anthropic's customer case study. At the time of that study, his team was exploring Claude's agent SDK (software development kit) to build specialized tools for incident detection and resolution.